**Q: For unattended automation in an SSO-enforced Sentry org, I understand you'd normally use an org-level token, and that the hosted MCP server wants it under a special scheme. Is that accurate, and can our admin change the scheme?**

That is accurate. The Sentry triage quickstart for Claude Managed Agents describes the standard answer as an organization-issued token, either an org auth token or an internal integration token, which is not tied to a user's session. Sentry's hosted MCP server accepts those only in this form:

```
Authorization: Sentry-Bearer <token>
```

Your admin cannot change it. The scheme name is a fixed property of `mcp.sentry.dev`, the same for every organization, and not something an org configures. It is the only way to hand an org-issued token to the remote server.